**How Google's auth libraries find GitLab's token in a Claude Code pipeline**

Google's auth libraries have to be told where GitLab's OIDC token is stored when Claude Code, through its beta GitLab CI/CD integration, runs on Google Cloud's Agent Platform. The example job puts the token on disk with `printf "%s" "$GITLAB_OIDC_TOKEN" > /tmp/oidc_token`. It then uses a shell heredoc, which fills in the two variables, to write an `external_account` credential configuration to `/tmp/cred.json`. The entry that points at the token file is `credential_source`.

```text
{
  "type": "external_account",
  "audience": "//iam.googleapis.com/${GCP_WORKLOAD_IDENTITY_PROVIDER}",
  "subject_token_type": "urn:ietf:params:oauth:token-type:jwt",
  "token_url": "https://sts.googleapis.com/v1/token",
  "credential_source": {
    "file": "/tmp/oidc_token"
  },
  "service_account_impersonation_url": "https://iamcredentials.googleapis.com/v1/projects/-/serviceAccounts/${GCP_SERVICE_ACCOUNT}:generateAccessToken"
}
```